**A Claude-based platform for in-house legal teams**

In-house legal teams that handle contract analysis, redlining and legal research are the intended users of one platform in claude.com's Powered by Claude directory, a curated list of businesses that use Claude. The vendor states that Claude drives those three workflows, supported by domain-specific prompting, system-level context and enterprise-grade guardrails. The platform, which describes itself as built on Claude, is GC AI.